Cyclists using a courier dispatch app keep asking whether rain is coming, and the team already has a lookup function. They need their agent on Claude Managed Agents (beta) to know the function exists and which argument it takes.

A custom tool declaration does this. It goes in the `tools` list at agent creation, and a JSON Schema in `input_schema` describes the input. In Python:

```python
agent = client.beta.agents.create(
    name="weather-agent",
    model="claude-opus-5-6",
    system="You are a concise weather assistant.",
    tools=[
        {
            "type": "custom",
            "name": "get_weather",
            "description": "Get the current weather for a city.",
            "input_schema": {
                "type": "object",
                "properties": {"city": {"type": "string"}},
                "required": ["city"],
            },
        }
    ],
)
```

Only the name, description and schema are stored. The function stays in the team's process, which runs it when an `agent.custom_tool_use` event arrives.